A freelance developer named Tomasz wrote an address check for his price-comparison agent. It parses each address and compares the hostname with a list, yet `example.com/deals` is refused while `https://example.com/deals` passes. He had assumed that addresses would be tidied up before his function saw them.

They are not. In the Anthropic Python SDK's browser toolset (`browser_toolset_20260801`), the `url_policy(context, url)` function that checks each `navigate` receives `url` exactly as the model wrote it. The string is not trimmed, not normalized, and no scheme is added. Tomasz's policy has to handle the missing scheme itself, for example by reading it as `https://`:

```py
import re

with_scheme = url if re.match(r"[a-z][a-z0-9+.-]*:", url, re.I) else f"https://{url}"
```

Stray spaces, capital letters and backslashes also arrive unchanged, so his policy must deal with those before it judges the host.